**After switching tunnel IDs on our Helm install (Claude Enterprise MCP tunnel), how does the chart find out about the new connect token?**

Through `tunnel.connectTokenSecret`, which names the Kubernetes Secret holding the token. Note the name it has now before changing anything. Then create a new Secret, named `tunnel-connect-` plus a timestamp, with the token under the key `connect-token`:

```bash
(
  printf 'Connect token: '; read -rs TOKEN; echo
  [ -n "$TOKEN" ] && printf %s "$TOKEN" |
    kubectl -n mcp-tunnel create secret generic "tunnel-connect-$(date +%Y%m%d%H%M)" \
      --from-file=connect-token=/dev/stdin
)
```

Set `tunnel.connectTokenSecret` to the name that `kubectl` prints. An install under another name uses that name in place of `mcp-tunnel`, and none of this is needed if your token is already on the correct tunnel's page.